**A hash that doesn't match what is on screen**

Oleksandr, a freelance web developer, pasted an approval hash from his notes into a Claude Code plugin install. The install didn't go through, and he can't tell whether the hash was the problem.

Running the install with `--json` shows it:

```bash
claude plugin install formatter@my-marketplace --accept-command <sha256> --json
```

The `--accept-command` flag (Claude Code v2.1.271 or later, from his own terminal and not inside a session) approves a marketplace-declared command by its `sha256`. When the command is displayed but not run, the result carries a `shownCommand` object describing it. If `shownCommand.acceptCommandMatched` is `false`, the hash he passed doesn't match the command now displayed.

Copying the new hash straight back in would approve something he hasn't read. He should review the command shown in `shownCommand` first, and only then re-run with that command's `sha256`.